**Where Claude Platform attributes usage, including the workspaces nobody created by hand**

Usage reporting on Claude Platform can be broken down by workspace, the unit that separates projects, environments or teams within an organization. The tool for this is the Usage and Cost Analytics API, which tracks both usage and costs by workspace. Each workspace is identified by an ID that begins with `wrkspc_`.

Two workspaces arise without an administrator making them. One is the default workspace, and the Usage and Cost Analytics API reports its usage and costs under its own ID. (The legacy Usage and Cost API shows `null` for that `workspace_id`.) The other is the Claude Code workspace, which Anthropic creates automatically when a member of the organization first signs in to Claude Code with a Claude Console account. It isolates Claude Code's API keys, usage and rate limits from the organization's remaining workloads.

The Python SDK exposes the usage query in its `beta` namespace. The function below takes a workspace ID and yields daily token counts:

```python
import anthropic

client = anthropic.Anthropic()

def daily_tokens(workspace_id):
    rows = client.beta.organization.analytics.usage.list(
        starting_at="2026-09-01T00:00:00Z",
        ending_at="2026-09-08T00:00:00Z",
        time_bucket_width="1d",
        workspace_ids=[workspace_id],
        group_by=["workspace_id"],
    )
    for row in rows:
        yield row.starting_at, row.group.workspace_id, row.usage.total_tokens

for start, workspace, tokens in daily_tokens("wrkspc_01JwQvzr7rXLA5AGx3HKfFUJ"):
    print(f"{start} {workspace}: {tokens}")
```

The arguments `starting_at` and `ending_at` set the period, `time_bucket_width="1d"` requests daily buckets, `workspace_ids` selects the workspace, and `group_by=["workspace_id"]` groups the rows by workspace. On each row, the ID is read from `row.group.workspace_id` and the count from `row.usage.total_tokens`.